**Writing a thin Python wrapper around Claude Managed Agents on Amazon Bedrock, with a TypeScript twin to follow. What's the full list of things I need to wrap?**

The list has three entries, because the SDK supports three Claude Managed Agents resources on Amazon Bedrock, where the product is in beta: agents, sessions and memory stores. In Python they are reached like this:

```python
from anthropic import AnthropicBedrock

client = AnthropicBedrock()

agents = client.beta.agents
sessions = client.beta.sessions
memory_stores = client.beta.memory_stores
```

In TypeScript, only the third name changes, to `client.beta.memoryStores`. If another Claude Managed Agents guide shows different names, keep these anyway. Those guides describe the Claude API, and on Amazon Bedrock these names apply.